Not every member of a Claude Enterprise organization can issue an Enterprise Admin API key, and those who can don't all have the same choices. A key with a scope such as `read:analytics`, which falls outside the Compliance API scopes, has to come from the primary owner, who may pick any scope. A key limited to Compliance API scopes can also come from an organization owner, provided that it's for their own organization.